**No single number for objecting to a subpoena**

Assuming one standard count of days for subpoena objections is unsafe, because the deadline is often whichever comes first: the compliance date or a fixed number of days after service. The applicable rule and any local variant have to be checked before a date is set. That caution appears in the deadlines step of `subpoena-triage`, a skill in the litigation-legal plugin that Anthropic publishes in its claude-for-legal repository.